To have the Claude Messages API remember a conversation briefly, begin with the request you already send: all messages so far, the `system` prompt and any `tools`. One extra field, along with the beta header `message-threads-2026-08-12`, tells the API to store that conversation plus Claude's answer. The stored copy is filed under the `id` of the response. This is the create step of the beta message threads feature, and the extra field is:

```json
"thread": {"type": "create"}
```